After an office move, a consultant who manages computers for a client has housekeeping to do. She must find a particular set of machines, change many of them at once, put some servers together under one heading and remove a retired laptop from the records.

The client uses Automox, and the official Automox MCP server lets Claude work in that environment on request. Its Claude marketplace listing shows device, group and search tools that include:

```
advanced_device_search
batch_update_devices
delete_device
create_server_group
check_group_exclusion_status
create_saved_search
create_zone
```

Judging by the names, her four chores correspond to advanced_device_search, batch_update_devices, create_server_group and delete_device. The remaining three cover group exclusion status, saved searches and zones. The server is packaged as a Claude Desktop Extension, and she uses it by asking Claude in plain language.